Maybe 12 hours a week is the saving that Joe Tustin, Principal Technologist for Applied AI at Cyera, estimated for the marketer who leads ticket review. Her agent polls her teammates' agents to keep everything current, while gatekeeper agents flag gaps such as an absent URL or Figma file ahead of submission. Previously the review took place in a weekly meeting lasting an hour or longer. Anthropic's Claude Enterprise case study describes this arrangement as an Asana agent for each member of Cyera's marketing team.